Hourly or slower is the pace for scheduled top-level status updates in a Slack incident channel, and they continue until resolution; an update that someone requests goes in the thread instead. Claude limits the content to facts from the channel's participants and what it has read itself. Versions for customers, executives or support come out as material that a person reviews and sends. These rules govern `incident-sitrep`, the situation report skill in Anthropic's claude-tag-oncall plugin.